`LanguageModelSession`, the session type in Apple's Foundation Models framework, is where an app using the beta Swift package Claude for Foundation Models picks its model. The app passes whichever model it wants to each session, so the app itself determines when Claude runs and when Apple's on-device model runs.

```swift
let model = ClaudeLanguageModel(name: .opus5_5, auth: auth) // auth holds the credential
let session = LanguageModelSession(model: model) // this session uses Claude
```